**Custom query tools and the API docs requirement**

A custom query tool is an MCP tool that accepts freeform endpoint paths, query strings, or request bodies that the caller constructs. For Anthropic's connector directory, its description must link to the target API or name that API explicitly.

- Passes: "Queries the Slack Web API, see https://api.slack.com/methods"
- Fails: "Makes a request to the API" with no further context

The requirement is limited to custom query tools. A purpose-built tool that calls a fixed endpoint internally needs no API docs reference.